**How the model is told a notification is automated**

When Claude Code passes a task notification to the model, it puts a notice in front that marks the content as an automated event. Developers on the TypeScript Agent SDK don't see identical wording in every case, since one kind of delivery gets a separate notice that additionally presents it as an assigned task. The subkind that receives this separate notice is `scheduled-trigger`.